Priya runs product for a grocery delivery app, and her team wants to release a reorder button next month. She has asked legal for sign-off before and received long notes that never said which items stood between her and release day.

The launch-review skill in the product-legal plugin, part of Anthropic's claude-for-legal GitHub repository, is written for that gap. It performs a full review of a launch against the team's own review framework and risk calibration, meaning the record of what blocks a launch at that particular company. The result is a memo that goes category by category, in the house format the team already uses. The skill states its aim this way: "a PM reads it and knows exactly what has to happen before they ship." Like every output of the plugin, the memo is a draft for attorney review.